# Decision guide: matching a Claude Desktop MCP failure to its fix

Local Model Context Protocol (MCP) servers are programs on your computer that supply tools to Claude Desktop, which starts them according to `claude_desktop_config.json`. Three different symptoms call for three different responses.

**The server never appears.** Work through five checks. Restart Claude Desktop completely, confirm that the syntax of `claude_desktop_config.json` is correct, examine the file paths it contains, read the logs for the reason the connection is not being made, and finally run the server by hand in a command line to surface any errors. For the log check, the relevant file is `mcp.log` in Claude Desktop's log folder, since it carries the general record of MCP connections and of connection failures.

**Claude tries the tools, but the calls fail silently.** This case has a shorter list. Look through Claude's logs for errors, verify that the server builds and runs without errors, and try restarting Claude Desktop.

**On Windows, the server fails to load with ENOENT.** Search its logs for an error that mentions `${APPDATA}` within a path. If one is present, you may need to give the server the expanded value of `%APPDATA%` through the `env` key of its entry in `claude_desktop_config.json`, placed alongside `command` and `args`:

```json
"env": {
  "APPDATA": "C:\\Users\\username\\AppData\\Roaming"
}
```

Put your own computer username in place of `username`, then launch Claude Desktop once more.

**No branch resolves it.** Move on to the MCP debugging guide, which has better debugging tools and more detailed guidance.